The reference "Web: Joining Meeting Timeout / Browser Restriction", part of the partner-built Zoom plugin for Claude in Anthropic's knowledge-work-plugins repository, opens with the errors it is meant to address. It says that forum threads often report messages like these three:

- "Joining meeting timeout"
- "Your network connection has timed out"
- "Your organization has disabled access to Zoom from the browser"

The three are given as examples of what gets reported when joining a meeting through the Zoom Meeting SDK for web fails.